N26's results one year after implementing Claude are reported in Anthropic's customer story about the bank. By then, N26 had automated up to 70% of tasks across targeted processes, with ongoing improvements continuing to raise that figure. It had also cut manual processing by up to 50% across specific processes. Both numbers are upper bounds for selected processes, not figures for the whole bank.